Claude Duet gained the ability to pay with Link in a beta feature that the Claude changelog announced on October 21, 2026. Link is Stripe's digital wallet, and a user connects it to Claude Duet to get started. The feature covers purchases that the user approves: Claude Duet makes the payment through Link after that approval has been given.